**Communication Security (OAuth 2.1 Section 1.5) in MCP**

"Communication Security", Section 1.5 of OAuth 2.1, is binding on Model Context Protocol (MCP) authorization implementations under specification version 2026-07-28. MCP spells out two specific consequences. First, all authorization server endpoints MUST be served over HTTPS. Second, all redirect URIs MUST either be `localhost` or use HTTPS. The `localhost` allowance is stated only for redirect URIs, while the rule for authorization server endpoints names HTTPS alone.